Kwame develops the OAuth service for a legal research product. His Claude connector works when users approve a consent screen, but a law firm wants its associates connected as soon as an administrator finishes setup.

Enterprise Managed Auth covers this on Claude Team and Enterprise plans. Claude presents a signed JWT called an identity assertion, and Kwame's authorization server returns an access token. His first step is to accept `urn:ietf:params:oauth:grant-type:jwt-bearer` at the token endpoint and advertise it in the authorization server metadata (RFC 8414). He also lists the profile for the Identity Assertion JWT Authorization Grant (ID-JAG):

```json
{
  "issuer": "https://auth.example.com",
  "token_endpoint": "https://auth.example.com/token",
  "grant_types_supported": [
    "authorization_code",
    "refresh_token",
    "urn:ietf:params:oauth:grant-type:jwt-bearer"
  ],
  "authorization_grant_profiles_supported": [
    "urn:ietf:params:oauth:grant-profile:id-jag"
  ]
}
```

The grant type goes in `grant_types_supported`, and the ID-JAG profile goes in `authorization_grant_profiles_supported`.